**Migration note: taking citable retrieval from the Messages API to Managed Agents**

Teams that move a retrieval feature between Claude products should check how each one handles `search_result` blocks, the content blocks that hold a developer's own text for Claude to cite. The feature is stable on the Claude API, Amazon Bedrock, Amazon Bedrock (bedrock-runtime), Claude Platform on AWS, Claude Models on Google Cloud (Anthropic managed and Google managed) and Microsoft Foundry. It is eligible for zero data retention (ZDR), with restrictions for Covered Models. Usage still differs by product.

| | Messages API | Managed Agents |
| --- | --- | --- |
| In a tool result | Accepted | Accepted |
| Directly in a user message | Accepted | Not accepted |

*What has to change*

1. Code that places pre-fetched or cached results in a user message needs a new home. Managed Agents takes search results only from tool results, so a tool must return them.
2. Every block should set `citations.enabled` to `true`.
3. Any interface that expects to read citations from `agent.message` events needs rethinking, because those Managed Agents events don't include citations.

A Messages API application whose custom tool already fetches content at runtime starts closer to the target, since its blocks travel in tool results today.

*The block itself*

Four fields are required: `type` with the value `"search_result"`, a `source` string, a descriptive `title` string, and `content`, an array of text blocks.

```json
{
  "type": "search_result",
  "source": "https://example.com/returns",
  "title": "Returns Policy",
  "content": [{"type": "text", "text": "Items can be returned within 30 days."}],
  "citations": {"enabled": true}
}
```